A technology consultant supports several advisory firms that each keep client investment data in a different place, and asks how one workflow finds the right system at each. The portfolio-rebalance-review skill in Anthropic's Claude for Financial Advisors plugin notes that, depending on the firm, the data can live in the portfolio platform (Orion Connect, Addepar or Envestnet/Tamarac) or in the custodian, for example Schwab. It therefore tells Claude to look for each platform's tools by the platform's own name to see which are actually connected, and not to guess at tool-name prefixes. A system counts as connected and callable when its tools are in Claude's tool list or come back from a `ToolSearch` by the system's own name, such as a search for Addepar.